# Troubleshooting: first start of the self-hosted Claude Managed Agents Compose stack

These entries cover the Docker Compose development stack for self-hosted Claude Managed Agents.

**The first build can't download what it needs.** That build pulls from Docker Hub, the Alpine package repositories and GitHub releases. Make sure the host has network access to each of them.

**The server container can't start its binaries.** Suspect the umask that was active when you unpacked the release archive. A value stricter than `022` removes the binaries' execute permission for other users. Change it and unpack again, replacing `<archive>` with the archive's name without `.tar.gz`:

```bash
umask 022
tar -xzf <archive>.tar.gz && cd <archive>/compose
```

**The stack doesn't start.** Open `.env`, the secrets file beside `docker-compose.yml`, and look for `CMA_PG_USER`. It names the PostgreSQL role, such as `cma_server`, and the stack requires it. While the file is open, check the other entries:

- `CMA_PG_PASSWORD` holds the database password.
- `ANTHROPIC_API_KEY` must hold your real Claude API key for model calls, not the placeholder `sk-ant-...`.
- `CMA_SERVER__API_KEY` holds the key that your applications send to the server.
- `CMA_STORE__CREDENTIALS_ENCRYPTION_KEY` holds the key that encrypts the secrets the server stores.

**The readiness check doesn't say ready.**

```bash
curl -s http://127.0.0.1:8400/cma-server/readyz
```

| Reply contains | Meaning |
|---|---|
| `"status":"ready"` | The server is ready. |
| `"status":"degraded"` just after start | First checks are running; retry in a few seconds. |
| `"status":"degraded"` that doesn't clear | Something needs investigation. |
| `"status":"not_ready"` | Something needs investigation. |